The agent helper is a signed binary that Claude Desktop on third-party (3P) uses to run chats, tasks, and Code sessions. Claude Desktop launches it when a user works in the Claude tab or the Code tab. The app keeps the helper under its user-data directory, with one exception: when the app was deployed with the Windows offline installer, the helper is inside the installed app package.